**One replica or several: a Service field to adjust**

Going from one replica of the self-hosted Agent Proxy to several means removing a line from the Kubernetes Service, and going back to one means restoring it with the value `true`. The rule holds when the readiness probe for the Claude Code proxy, which is in public beta, points at `/readyz`, as in the example Deployment:

```yaml
readinessProbe:
  httpGet:
    path: /readyz
    port: 8081
  timeoutSeconds: 5
```

The line in question is the Service field `publishNotReadyAddresses`.